**Worked Example: Listing and Saving Zoom Recordings for January 2025**

This example follows the API Architecture guide in the rest-api skill of the Zoom plugin, a partner-built Claude plugin in anthropics/knowledge-work-plugins. A developer wants to find one month of recordings and save one of them to disk.

*Authenticating.* Every Zoom REST API request needs a Bearer token, so each call below carries the header `Authorization: Bearer {access_token}`.

*Listing the recordings.* The recordings list is one of the endpoints that take date-only parameters. The `from` and `to` values are written as `YYYY-MM-DD`, with no time part:

```bash
GET /v2/users/me/recordings?from=2025-01-01&to=2025-01-31
```

Here `me` stands for the authenticated user of a user-level OAuth app. A Server-to-Server OAuth app cannot use `me` and supplies a real `userId` or email instead.

*Downloading.* A recording's `download_url` is dynamically generated, and fetching it requires authentication. The method the guide recommends is the Bearer access token in the Authorization header. In Python the download looks like this:

```python
import requests

response = requests.get(
    download_url,
    headers={'Authorization': f'Bearer {access_token}'},
    allow_redirects=True,
    stream=True
)

with open('recording.mp4', 'wb') as f:
    for chunk in response.iter_content(chunk_size=8192):
        f.write(chunk)
```

The call sets `stream=True`, and the loop writes the response to `recording.mp4` piece by piece through `iter_content(chunk_size=8192)`. The Node.js version in the same guide reads the file with `await response.arrayBuffer()`. Had the download been triggered by a webhook, the `download_access_token` from the webhook payload could have served as the Bearer token.